**Q: I'm reading through Anthropic's Claude for Financial Advisors plugin. I assumed that when it queries CAIS about a client it picks up the advisor's last CAISey conversation to save time. Is that how it works?**

No. The file `providers/cais/ask-caisey.md` in the GitHub repository anthropics/claude-for-financial-advisors tells Claude that each read of CAIS opens its own thread with CAISey, CAIS's assistant, through the `ask_caisey` tool. The first question therefore carries no `session_id`. A session ID handed over in Claude's dispatch, listed by `list_caisey_sessions`, or seen anywhere else is never one to use. The file tells Claude never to list, read back or continue an earlier thread, and that holds even when Claude was handed the tools that do those things.